A computer science student, Kofi, wants the official plugin catalog in Claude Code. He tries `/plugin marketplace add claude-plugins-official`, then guesses at `/plugin marketplace add marketplace.anthropic.com`. Both attempts fail.

Claude Code calls these catalogs marketplaces, and it adds one from a GitHub `owner/repo` shorthand, an `https://` or `http://` URL, a `user@host:path` SSH URL, or a local path. A bare name matches none of those forms, and neither does a bare hostname, so Claude Code replies `Invalid marketplace source format` or `That isn't a marketplace source`.

Kofi can add the official marketplace with its shorthand:

```text
/plugin marketplace add anthropics/claude-plugins-official
```

Its clone URL works as well:

```text
/plugin marketplace add https://github.com/anthropics/claude-plugins-official.git
```

Afterwards, `/plugin marketplace list` shows the marketplace.